After a promotion, a head of engineering at a logistics company spends most of his week in meetings. When a question comes up about a service he last worked on in the spring, he dreads losing a whole day rereading the code before he can contribute.

Joel Hron, CTO of Thomson Reuters, described using Claude Code for this kind of catching up in Anthropic's July 8, 2026 article about his company. Hron said Claude Code let him "be far more technical again." By his account, he could come up to speed on a codebase he hadn't touched in months within minutes rather than a day. The figure is Hron's report of his own experience as an executive returning to code. The same article noted that Thomson Reuters employees use Claude Code to get up to speed on codebases and to build long-running agents.